Lucía maintains an online shop for handmade ceramics, and parcels keep coming back because customers mistype their addresses. She has installed the Amazon Location Service plugin from the Claude plugin marketplace and wonders what she should type to get started.

The plugin is used by asking Claude to help add location features to a project. Its listing gives five example prompts:

- "Add an interactive map to my web app using Amazon Location Service"
- "Implement a places search autocomplete with Amazon Location Service"
- "Calculate a driving route between two addresses and display it on a map"
- "Set up geocoding to convert addresses to coordinates in my app"
- "Add address verification to my checkout form using Amazon Location Service"

The last prompt matches Lucía's problem, and address verification is one of the plugin's six capability areas.